A systems administrator has read that sandbox supervisors can write structured JSON logs to disk. She would like to load those files, but on her Docker host she finds none.

The openshell-policy reference in anthropics/claude-quickstarts has a command for such files. Where the OpenShell supervisor writes OCSF JSON to `/var/log/openshell-ocsf.*.log`, with `ocsf_json_enabled`, `agentpolicy ingest-ocsf` stores the records the same way the stream collector stores its events. Records are deduplicated by `metadata.uid`.

Under OpenShell 0.1.2's docker driver, however, the supervisor does not write these files, so there is nothing to ingest. On that setup the evidence of what agents used comes from `agentpolicy collect-audit`, which follows the gateway's `WatchSandbox` stream and appends allowed decisions under `state/ocsf`.